Nine values can describe a user's organization role when the Anthropic Terraform provider, a public beta, lists an Anthropic organization's users. They are "user", "primary_owner", "owner", "membership_admin", "managed", "developer", "claude_code_user", "billing" and "admin". A configuration finds the value in the `role` attribute of each item that the `anthropic_organization_users` data source returns.

```hcl
data "anthropic_organization_users" "members" {}

output "role_by_id" {
  value = { for u in data.anthropic_organization_users.members.items : u.id => u.role }
}
```